Single-install removal in Claude Enterprise MCP tunnels acts on one install, meaning the copy of the tunnel stack that runs on one cluster or one host. It takes that install away and leaves two things as they were: the tunnel itself and the connectors that use it. The procedure has one boundary. It doesn't apply to the last install of a tunnel, because at that point the right action is to remove the tunnel.